**Worked example: converting stored Skill versions in a Python service's configuration**

A Python service keeps a table of custom Agent Skills and the version each job runs. The table was filled under the `skills-2025-10-02` beta, so a version looks like `"1759178010641129"`, an epoch-microsecond string.

The team first stops sending `anthropic-beta: skills-2025-10-02` by moving its Skill management calls from `client.beta.skills` to `client.skills`. Its SDK predates 1.2.0, and such releases attach the header from the beta namespace even with no beta names passed, so the switch is necessary.

Next comes the sync code that fills the table:

| Before | After |
| --- | --- |
| `display_title` | `display_name` |
| `latest_version` | `latest_version_id` |
| `source` compared to `"custom"` | `source.type` compared to `"custom"` |
| Epoch-microsecond version | The version's `id`, or `latest` |

Production jobs get a pinned ID. A Skill reference in a Messages request accepts a version ID or `latest`, plus the catalog version when the Skill is one of Anthropic's:

```python
response = client.messages.create(
    model="claude-opus-5-6",
    max_tokens=4096,
    container={
        "skills": [
            {
                "type": "custom",
                "skill_id": "skill_01AbCdEfGhIjKlMnOpQrStUv",
                "version": "skver_01AbCdEfGhIjKlMnOpQrStUv",
            },
            {"type": "anthropic", "skill_id": "xlsx", "version": "latest"},
        ]
    },
    messages=[{"role": "user", "content": "Analyze sales data"}],
    tools=[{"type": "code_execution_20250825", "name": "code_execution"}],
)
```

The last task concerns a script that sends `DELETE /v1/skills/{skill_id}` for old rows. It used to depend on the beta refusing whenever versions existed. The endpoint now deletes those versions along with the Skill, so the team adds a check that skips any Skill still named in the table's active rows.